Now that a suspension is over, the Java back end of a route planner for commercial laundries still refuses to renew tokens for some customers. An engineer proposes one update that unblocks them all.

The app uses Linked billing (Claude Platform OAuth, in beta). Its stored record for each connection, the link between a customer's Claude organization and a user profile, has a hold flag meaning that the refresh token might have been used. The reason is either `lost` or `invalid_grant`. When a suspension ends, the hold is cleared only where the reason is `invalid_grant`. A `lost` hold stays, since sending that refresh token again can end the customer's link.

In Java the check reads `holdReason` and clears `onHold`, as in TypeScript and PHP. Python uses `hold_reason` and `on_hold`, while C# and Go use `HoldReason` and `OnHold`.